**Q: I plan to allow everything under `/public/` in my srt-proxy decider. Am I right that I have to watch for `..` myself?**

Yes. In the `req` frame that Anthropic Sandbox Runtime's `srt-proxy` sends its decider (the process that allows or denies each request), `path` and `query` are the request target as the client spelled it. Dot segments and percent escapes are not resolved, and `query` is left out when there is none. A prefix-matching decider has to refuse dot segments, both `..` and `%2e%2e`, on its own: `/public/../admin` begins with `/public/`, and the upstream may resolve it. A decider that matches paths exactly is in a different position, since it refuses an unusual spelling of an allowed path.